**Q: GovCloud deployment. Same steps for managing M365 write actions?**

Don't assume so. The write-action controls for the remote Microsoft 365 connector in Claude Desktop on 3P, such as approving or revoking write scopes on the **M365 MCP Server for Claude** app in Microsoft Entra, apply to the connector service at `microsoft365.mcp.claude.com`.

FedRAMP and GovCloud deployments use a different connector app ID and a different connector service hostname. For write actions on either kind of deployment, contact your Anthropic representative instead of following the steps meant for `microsoft365.mcp.claude.com`.